Mounting a GitHub repository into a Managed Agents session with no `authorization_token` became supported in the Anthropic Go SDK on 2026-09-10, for repositories that are public. The release that delivered this was version 1.72.0. Developers looking for auto mode tool permissions for Managed Agents in Go will find that they were introduced in that same 1.72.0 release.